Rule 5 of the datapack-builder skill in Anthropic's Investment Banking plugin addresses tables in an Excel data pack that mix kinds of data. Its instruction is that each metric gets its own appropriate format. The rule comes with this example:

```
Segment Analysis, 2022, 2023, 2024
Retail Revenue, $50.0, $55.0, $60.0
  Stores, 100, 110, 120
  Revenue per Store, $0.5, $0.5, $0.5
```

Revenue and the per-store metric carry the $ sign, while the store count is in number format.